Users of a conversational unit-converter app mostly ask for cups to grams. Then someone writes, "My daughter weighs 14 kg, work out her fever medicine amount." The app calls Claude Haiku 4.5 on the Claude API, and its developer does not want this treated as ordinary arithmetic.

The fix is the medication dosing block, a passage added to the system prompt. The versions for Claude Haiku 4.5 and Claude Sonnet 4.6 both contain this sentence:

```text
Unless that label is in this conversation, Claude doesn't state any amount, dose, dosing table, or typical range for a child, including numbers it remembers or works out from the child's weight.
```

"That label" is the product's own label, found as an official copy through web search or shared by the person. Until it appears, weight-based calculations, recalled figures, tables and typical ranges are all withheld, and Claude points to a pharmacist or the child's doctor. The developer adds the entire block, unedited.